To see why round three of a gardening-advice chatbot beat round two, its maintainer keeps two terminal windows of raw conversation logs open and a git diff in a third. Lining up the same question across both versions takes her most of an hour.

In the `/claude-api hillclimb` eval loop from the claude-api skill, the full report viewer, `build-report.mjs`, gathers that material into one file. Run with `node` or `bun` on the flow directory `.claude/hillclimb/<flow>/`, it writes a self-contained `report.html` into that same directory. The page holds an exec-summary table, trend charts, a side-by-side transcript comparison and the diff for each round. She can put two versions' answers next to each other and look at the change that separates them. These views belong to the full viewer; the fallback, `build-report-lite.mjs`, writes a summary table and per-case rows with trace links.